# Worked example: 40 staff, 25 Claude Team seats

A nonprofit has signed its AI use policy and is ready to move staff onto its Claude Team account. Earlier, staff answered a short check-in about how they use AI. Maya, an Owner, runs the rollout.

**Counting.** She opens Organization settings > Organization and access and reads Total seats: 25. She checks before sending anything, since each invitation takes a seat immediately. Nine people asked for access, but she intends to fill every available seat, because the policy tells staff to use the organization's account in place of personal ones.

**Choosing the first wave.** Seats are short, so she invites in waves. The check-in answers showed the most use in fundraising and communications, and those teams go first. Everyone else hears when their turn will come. The policy applies to all 40 people from day one.

**Inviting.** Maya sends email invitations from Organization settings > Members. A pending invitation holds one purchased seat, and email is the route that keeps her within 25.

**Announcing.** Her note goes out the same day. It links the policy, asks people to use the organization's Claude account instead of personal AI tools for work, carries the "you said, we decided" paragraph showing how staff input shaped the rules, and names the policy owner and the support route. The Claude for Nonprofits plugin isn't on for her organization, so she leaves out the line about asking Claude "can I use Claude for this?" She repeats the message at the next all-staff meeting, asks managers to raise it, and pins the policy.

**One week later.** Under Organization settings > Members she resends four pending invitations, then opens Analytics from her user menu to see who has started.